Three tools named `check_email_for_scam`, `check_text_for_scam` and `check_website_url` appear together in a single entry of the Claude marketplace on claude.com. By their names, they deal with emails, texts and website URLs. The entry that lists all three is McAfee, a scam-detection listing described as "Instant scam protection for messages, links, and more."